`initial_events` is a parameter on `POST /v1/sessions`, the request that creates a Claude Managed Agents session. It seeds the new session with up to 50 events of the types `user.message` and `user.define_outcome`. When the list is non-empty, the agent loop starts as part of that same call, which removes the need for a separate send-events request to begin work.